**Q: With the local Microsoft 365 connector in Claude Desktop on 3P, my mail and files never leave my laptop, right? That's what "local" means?**

Not quite. "Local" describes where the connector runs. It is a Microsoft 365 server that Claude Desktop on 3P starts as a local process on each user's device. You sign in to Microsoft Entra on that device, and the server calls Microsoft Graph, Microsoft's data API, directly from it. No Microsoft 365 data or tokens pass through Anthropic's infrastructure.

The content still travels once Claude reads it. An email or document that Claude reads becomes part of the conversation, and the conversation goes to your organization's inference provider.